**`CMA_PG_USER` and the other `.env` entries**

`CMA_PG_USER` names the database role for a self-hosted Claude Managed Agents Compose stack, and the stack doesn't start when it is missing. Four more entries accompany it in `.env`:

- `CMA_PG_PASSWORD` is the database password.
- `ANTHROPIC_API_KEY` is the Claude API key that the server uses for model calls.
- `CMA_SERVER__API_KEY` is the server API key that your applications send.
- `CMA_STORE__CREDENTIALS_ENCRYPTION_KEY` encrypts the server's stored secrets.